Three directories serve as fallback places to find the esptool executable during M5Stack onboarding. On Windows the folder is `%APPDATA%\Python\Python3XX\Scripts\`, on Linux it is `~/.local/bin/`, and on macOS the pattern is `~/Library/Python/*/bin/`. Searching them is a backstop to the check for an importable `esptool` module. The search belongs to the m5-onboard skill in the cwc-makers plugin of Anthropic's claude-plugins-official repository.